"That's just a price cut," says the skeptical co-founder of an e-commerce plugin shop, whose ticket-fixing agents run on Claude Sonnet 5 and Claude Opus 5. He doubts the newer versions do the work more cheaply.

Anthropic's SWE-bench Pro subset results, at each model's default effort, separate the two effects. Claude Sonnet 5.5 cost 87% less per solved task than Claude Sonnet 5, and still 85% less at Claude Sonnet 5's prices. Claude Opus 5.5 cost 78% less than Claude Opus 5, and about 69% less at Claude Opus 5's prices. Most of the saving survives with prices held constant.

He is right to be wary of copying those numbers into a budget, because the saving depends on the work. The Opus upgrade saves 40% on typical workloads, and the Sonnet upgrade up to 30% for most work. The shop measures cost per solved task on its own tickets.